**Q: Has any bank commented on running Claude in its own data centers through AWS AI Factories?**

A: Akbank, a bank in Türkiye, did so in Anthropic's announcement of Claude via AWS AI Factories. Akbank said that, like other banks in Türkiye, it operates under strict local regulations on where its systems and data must reside. It said it sees "significant potential for Claude running on AWS in our data centers" to create value across its business by helping teams resolve customer requests faster and better manage risk. The bank also described AWS AI Factories as "an important opportunity to build the sovereign infrastructure we need in Türkiye to help shape the future of AI-powered banking in our region."